# A Tour of Two SDK Namespaces: `client.beta.files` and `client.beta.sessions`

Developers using Claude Managed Agents from TypeScript work with these two beta namespaces. Each has a method called `list`, and the two are called differently.

## `client.beta.files`

This namespace moves data in both directions. `upload` provides the input files that a session mounts. `list` and `download` collect what the agent wrote to `/mnt/session/outputs/`.

To see one session's files, pass the session ID as `scope_id` along with the beta flag:

```typescript
const files = await client.beta.files.list({
  scope_id: session.id,
  betas: ["managed-agents-2026-04-01"],
});
```

Expect mounted inputs in `files.data` next to the outputs, and pass over any entry whose `downloadable` field is false. Treat `f.filename` as untrusted and never write to a path derived from it. A safe layout names each file by `f.id` inside a folder such as `session_files/${session.id}`, prepared with `fs.mkdirSync(outDir, { recursive: true })`.

## `client.beta.sessions`

Besides `create`, this namespace has four management calls. Three take a session ID, recognizable by its `sesn_` prefix, and `list` needs no arguments.

```typescript
const session = await client.beta.sessions.retrieve("sesn_011CZxAbc123Def456");
console.log(session.status, session.usage);

const sessions = await client.beta.sessions.list();

await client.beta.sessions.delete("sesn_011CZxAbc123Def456");

await client.beta.sessions.archive("sesn_011CZxAbc123Def456");
```

These lines illustrate each signature separately and are not a sequence to run. For a session's current state or its usage, call `retrieve` and read `status` or `usage` from the result.